**The international-expansion skill: purpose and scope**

Anthropic's claude-for-legal GitHub repository includes the Employment Counsel Plugin, named employment-legal, which supports in-house employment law workflows. One of its skills, international-expansion, is a reference framework for planning how a company will carry out hiring in another country. It has four parts: framing of the choice between an EOR (employer of record) and the company's own legal entity, cross-functional triggers for tax, finance and HR, structured briefing requests for outside counsel, and a persistent gap tracker.

The skill's stated rationale is a problem of ownership. It says that international hiring "gets handled sloppily at scaleups because nobody owns the full picture," and it names a blind spot for each of three functions. Legal understands the employment-law questions but not those about permanent establishment (PE) risk, meaning the chance that a role creates a taxable presence in the country. Finance understands the cost model but not the employee-representation triggers. HR has the comp benchmarks but does not know the Day 1 compliance requirements.

None of these functions is replaced by the skill. Its work is to map the terrain, to draft the right questions for each stakeholder, to write a briefing request that walks outside counsel through the country-specific issues, and to create a tracker that keeps the project moving from one session to the next.

The skill's starting point is fixed as well. It takes the expansion as already decided and describes itself as not being a "should we expand?" framework. A company still weighing whether to enter a country is asking a question that the skill does not address.